The Skills list in a Claude Messages API `container` is part of the prefix that prompt caching reuses, because Agent Skills render into the system prompt in a fixed order. An identical list gives a cache hit, and a changed list breaks the cache. For the best caching performance, send the same list in the same order on every request. These two Python values produce different prefixes, so moving from the first to the second is a cache miss:

```python
first = {"skills": [{"type": "anthropic", "skill_id": "xlsx", "version": "latest"}]}

second = {
    "skills": [
        {"type": "anthropic", "skill_id": "xlsx", "version": "latest"},
        {"type": "anthropic", "skill_id": "pptx", "version": "latest"},
    ]
}
```